**Code review: moving a Claude Haiku 4.5 extraction job to Claude Sonnet 5.6**

This pull request changes the model of a Messages API job that extracts fields from invoices. The old request ran without thinking, set `temperature`, forced a tool call, ended with a prefilled assistant turn, and used `output_format`. Only the model ID has changed so far, so these comments block the merge.

**1. Delete `temperature`.** Sampling parameters must be removed when coming from Claude Haiku 4.5, and likewise from Sonnet 4.6, Sonnet 4.5, or Sonnet 4.

**2. Replace the prefill.** A prefill is an assistant turn that the caller starts for the model. Code from Haiku 4.5, Sonnet 4.5, or Sonnet 4 has to replace it.

**3. Stop forcing the tool.** Use `auto` together with strict tools. The same fix applies from Sonnet 5, Sonnet 4.6, Sonnet 4.5, Sonnet 4, and Haiku 5.5. Sonnet 5.5 is the one starting model whose checklist omits it.

**4. Fix the schema path.** Replace the `output_format` parameter, a step for Haiku 4.5 and Sonnet 4.5 code. Once the job relies on strict tools or structured outputs, strip nonstandard keywords from the schemas and add handling for output that fails them. Those two tasks apply from any model.

**5. Plan for thinking.** Because this job ran without it, move to adaptive thinking at `low` effort and raise `max_tokens`. These request fields should appear:

```json
{
  "model": "claude-sonnet-5-6",
  "output_config": { "effort": "low" }
}
```

Any of our other Haiku 4.5 jobs that set a thinking budget need an effort level in its place. That rule also covers Sonnet 4.6, Sonnet 4.5, and Sonnet 4 code.